**Worked example: preparing a repository for testing with Qlane**

Suppose a developer has a web app in a repository and has added Qlane, a browser-testing connector from the Claude marketplace, to Claude. The steps below follow the capabilities that Qlane's listing describes, each paired with the group of tools that covers the same subject.

**Step 1: set up and confirm startup.** In a conversation, the developer asks for testing to be set up for the repository, then asks whether the app starts. The listing says both can be done from a conversation. The connector's tools in this area are:

- Projects: `create_project`, `get_project`, `list_projects`, `resolve_project`
- Repositories: `list_source_repositories`
- Environments and startup: `create_environment`, `get_environment`, `list_environments`, `get_boot_check`
- Requests: `request_environment_variables`, `request_test_credentials`

**Step 2: get test cases.** The developer starts a QA baseline, a quality assurance pass in which Qlane explores the app and writes its test cases. Six tools carry test cases in their names: `draft_test_cases`, `get_test_case_drafts`, `create_test_cases`, `get_test_case`, `list_test_cases` and `archive_test_case`.

**Step 3: plan for a change.** Later the developer changes the app's code, which produces a diff, the record of what was altered. The developer asks for that diff to be turned into a test plan. The test plan tools are `create_test_plan` and `get_test_plan`.

**Step 4: run.** With a plan in hand, the developer starts a test run, the remaining action that the listing offers alongside planning from a diff and starting a baseline.